Devon works in Claude Code with Claude Sonnet 5.6 and wants to decide for himself which model handles each request. He would prefer the session to stop and wait than to continue on a model he didn't pick.

He should turn off automatic model switching, which re-runs a flagged request on another Sonnet model. It is on by default for Claude Sonnet 5.6 and Claude Sonnet 5.5 in the Claude apps and Claude Code, and it can be turned off anytime:

1. Go to Settings > Capabilities, or Config > MODEL & OUTPUT in Claude Code.
2. Toggle "Switch models when a message is flagged" off.

With switching off, a request that would fall back pauses the chat. Devon can then edit his message and retry on Sonnet 5.6 or Sonnet 5.5, or manually send the same message to a different model.